`version`, `purpose`, `session`, `principal`, and `request_id` are the top-level fields of the JSON body that a self-hosted Claude Managed Agents server sends by `POST` to your `oauth_exchange` assertion callback. The callback is the HTTP endpoint you build to return a signed assertion, which the server exchanges for a short-lived model gateway token. Write it to ignore any field that it doesn't know.

```json
{
  "version": 1,
  "purpose": "inference",
  "session": {
    "id": "sesn_011CZkZAtmR3yMPDzynEDxu7",
    "agent_id": "agent_011CYm1BLqPXpQRk5khsSXrs",
    "environment_id": "env_01595EKxaaTTGwwY3kyXdtbs"
  },
  "principal": {
    "issuer": "https://login.example.com/oauth2/default",
    "subject": "00u1a2b3c4d5e6f7g8h9"
  },
  "request_id": "req_011CSHoEeqs5C35K2UUqR7Fy"
}
```